**Q: Our hosts get killed without warning now and then. Which knobs on the self-hosted Claude Managed Agents poller deal with abandoned work, and with signalling stop?**

Two separate options cover this. `reclaim_older_than_ms` handles the crash case: when a work item is still leased to a worker that has died, the poller re-claims it. `auto_stop` is about cleanup, and posts a stop signal after the poller's iterator exits.

In a container-per-session design, decide who owns the stop call. If the launched container makes it, set `auto_stop=False`. That applies when the entrypoint is `handle_item()`, which force-stops the item itself. A Python example:

```python
client.beta.environments.work.poller(
    environment_id=environment_id,
    environment_key=environment_key,
    reclaim_older_than_ms=2000,
    auto_stop=False,
)
```